`compliance_api_accessed` activities cover failed Security posture requests as well as successful ones. A call to the Compliance API's `GET /v1/compliance/organizations/{organization_id}/security_posture` that ends in an error still records exactly one such activity, provided three things hold. The key was a key for the parent organization or a key for a single organization on Claude Enterprise. The request passed the key, scope, and version checks. It included no query parameter.